Every morning, a property-management company's agent collects maintenance tickets from a tenant portal and checks parts prices through a vendor's API. The developer wrote a small service whose only job is to hold the logins for both systems and pass them along, and she would like to stop maintaining it.

Claude Managed Agents (beta) has vaults for this job. A vault stores credentials that Anthropic manages on the developer's behalf, and it holds two kinds. MCP credentials cover the tenant portal, which the agent reaches as an MCP server. An `environment_variable` credential covers the vendor's API key, and is substituted into outbound requests at egress. She creates the vault with `POST /v1/vaults`, adds each secret with `POST /v1/vaults/{vault_id}/credentials`, and attaches the vault to a session through `vault_ids`. These requests need the `anthropic-beta: managed-agents-2026-04-01` header.